**Q: I administer Claude in Slack for our company. We hit the cap of 20 channel rules a while ago, and people also complained about Claude introducing itself in our admins-only channels. Any movement on either?**

Both changed with the Claude Code 2.1.293 release on October 7, 2026, under Claude Tag (Claude in Slack). The limit on channel rules in Claude Tag admin settings went from 20 to 50. That limit of 50 applied to each workspace and also to the organization-wide Slack page. The same release changed how Claude in Slack enters announcement channels, meaning channels where only admins can post: it began joining them without posting its intro. The intro change was described for announcement channels specifically.